# Decision guide: which Managed Agents event answers your question?

The Claude Managed Agents session stream (`GET /v1/sessions/{session_id}/events/stream`, beta header `managed-agents-2026-04-01`) carries many event types. Four of them concern configuration, instructions, spending and tool results.

**You want to know whether a configuration change took effect.** Watch for `BetaManagedAgentsSessionUpdatedEvent`. It is emitted when an UpdateSession request altered one or more fields. Read it as a list of changes, not a full configuration, because fields outside the update are absent. The new settings govern the session starting with the next turn.

**You want to see system-role content added partway through a conversation.** Look for `BetaManagedAgentsSystemMessageEvent`. This mid-conversation system message carries content that is appended to the session as a `role: "system"` turn. It differs from the updated event in what it represents: one is a turn in the conversation, and the other is a report of changed session fields.

**You want to track consumption.** Use `BetaManagedAgentsSessionUsageEvent`. It arrives periodically and reports the session's usage so far together with its tracked list cost. Since the figures are cumulative, the newest snapshot supersedes older ones.

**You need to return the output of a tool.** The choice depends on the kind of tool.

- For a tool from the agent toolset on a `self_hosted` environment, the client sends `BetaManagedAgentsUserToolResultEvent`. In such environments the client, not the server, executes sandbox-routed tools.
- On any other environment that event is not valid.
- For a custom tool, the client reports the result with a different event, `user.custom_tool_result`.